The metrics-review skill in Anthropic's Product Management plugin lays out its workflow in five numbered steps. Step 1 is to gather metrics data, step 2 is to organize the metrics, step 3 is to analyze trends, step 4 is to generate the review, and step 5 is to follow up. The skill is kept in the GitHub repository anthropics/knowledge-work-plugins.